**Restoring rules from a nightly snapshot**

Every night, a ski resort operator's job saves the full JSON of each network rule that governs Claude's requests. When someone changes a rule by mistake, the developer wants to post last night's copy back as it is.

The saved object needs trimming first. In the Claude Tag API (beta, Claude Enterprise organizations only), each rule is a Bundle's domain entry. A response holds `match` and `action` along with fields such as `id`, `type`, `bundle_id`, `read_only` and timestamps. An update should carry only `match` and `action`. It must also leave out `match.condition`, an extra Common Expression Language (CEL) condition that the API can't set.

```python
# saved is the domain entry's JSON, parsed into a dict
body = {
    "match": {k: v for k, v in saved["match"].items() if k != "condition"},
    "action": saved["action"],
}
```

The job sends `body` to `POST /domains/{domain_id}`. Entries with `read_only` set to `true` reject updates with `domain_read_only`.